**Q: A coworker mentioned that Claude Code can now write JavaScript to use its tools. What is that called, and is it on for everybody?**

The feature is Code Mode. Claude Code 2.1.323, released November 12, 2026, added it as a mode in which Claude writes JavaScript to call its tools. It was not switched on for everybody: it shipped as an experimental opt-in, so it has to be turned on before Claude works that way. It can also be turned off for an organization, which matters if your Claude Code use falls under one. Updating to 2.1.323 therefore made Code Mode available without enabling it, and its experimental status is worth keeping in mind if you try it.